Every Friday, an office manager at a dental practice copies Claude's chat replies into blank documents and fixes the formatting by hand. He would rather receive the finished file.

With code execution and file creation, Claude makes the file itself. The supported formats are Excel spreadsheets (.xlsx), PowerPoint presentations (.pptx), Word documents (.docx) and PDF files. On his Pro plan the feature is on by default. Its toggle is in Settings > Capabilities, labeled Code execution and file creation, or Create and edit files in the updated Settings layout.

He types a request such as "Create an Excel spreadsheet to track monthly expenses" and spells out the structure, content and formatting he wants. He can then download the result from the conversation or save it directly to Google Drive. The output may need review and refinement before it meets his exact requirements.